**Listing todos and editing imported memory files**

Seeing the current todo items in a Claude Code session takes one command, `/todos`. Editing every imported memory file directly is handled by `/memory`, which gained that ability in the same release. Vertex users also received global endpoint support for supported models then. The release that delivered these three changes to Anthropic's agentic coding tool was Claude Code 1.0.94.